Quote revisions need stored inputs to re-derive from, and one day someone will ask how good the estimates were. For both reasons, each operation's details stay with the quote: date derived, every source cited, the geometry estimate's `document_ref` and approval state, quantity breaks priced at, setup and run as low, expected and high with units, cutting data basis, path, rung (rank of the hours source), machine class, work center, `op_seq`, revision priced to, and part. Claude for Manufacturing's quote-build skill calls this the operation record.